Lin knows one corner of the Model Context Protocol (MCP) codebase better than almost anyone, yet every reviewed fix waits until she finds someone with permission to merge it. She keeps a personal spreadsheet of stalled pull requests and sends reminders.

The role that would change this is Maintainer. SEP-2148, the MCP Contributor Ladder (a Final process proposal created 2026-01-15), describes Maintainers as trusted stewards who take operational responsibility for specific areas. They hold merge privileges for the areas that they own, which means Lin's rights would cover her area and not the whole project.

The role carries four further privileges. A Maintainer can sponsor new Maintainers, participate in roadmap and prioritization discussions, take part in releases, and appear in `MAINTAINERS.md`. Reaching it takes at least 6 months as a Member, a sponsor, and approval by Core Maintainers.